Two chores sit on the backlog of a dental-office software team. One is checking appointment details on a website. The other is entering the same details into a scheduling program that runs as a desktop window. The team wants to know whether one Claude tool handles both.

Claude Platform has a separate tool for each kind of surface. The browser use tool lets Claude navigate to webpages, read them, and interact with them, which matches the website chore. The computer use tool gives Claude screenshots of a desktop and lets it work the mouse and keyboard, which matches the scheduling program.

Both tools can be run through toolset classes in the Anthropic Python and TypeScript SDKs, which are in beta. For each one, the team provides a driver that operates the browser or the desktop.